**Effort is mostly a latency knob, right? I figured changing it on Claude Opus 5.5 barely moves cost or coding quality.**

It moved both substantially in Anthropic's internal coding benchmark of 134 repository tasks on Claude Managed Agents (October 21 to 23, 2026). Taking Claude Opus 5.5 from `medium`, its default effort level, down to `low` cost 62% less per attempt, with a 95% interval of 59% to 64%. It also passed 9.1 percentage points fewer attempts (interval 5.0 to 13.3). In absolute terms, that was $4.78 USD and 72.1% at `medium` against $1.84 USD and 63.0% at `low`. This comparison was added after the runs, and the costs are list-price token costs that exclude session runtime.